Back from leave, a paralegal supporting a foreign hiring project has lost the thread. Before reporting any news, she wants a quick picture of where things stood and who owns the urgent tasks.

The `expansion-update` skill in Anthropic's employment-legal plugin (claude-for-legal repository) provides that picture before it asks for changes. After reading the country's expansion tracker, the file holding the project's items, Claude is told to show the current state in this format:

```
[Country] Expansion — last updated [date]
Open: [N] | In progress: [N] | Done: [N] | Blocked: [N]

Next priorities (open items with earliest due dates or highest-dependency):
  [item] — owner: [owner]
  [item] — owner: [owner]
  [item] — owner: [owner]
```

The summary gives the last-updated date and counts for four statuses. The next priorities are chosen from open items with the earliest due dates or the highest dependency, each listed with its owner.